**Q: I'm building one error-handling template for every Claude SDK we use: Ruby, Java, C#, PHP, Go and Rust. Can they all follow the same skeleton?**

Four of the six can. The Anthropic Ruby, Java, C# and PHP SDKs share one order: the not-found class (404), then the rate-limit class (429), then a base class.

- **Ruby:** `Anthropic::Errors::NotFoundError`, `Anthropic::Errors::RateLimitError`, `Anthropic::Errors::APIStatusError`
- **Java:** `NotFoundException`, `RateLimitException`, `AnthropicServiceException`
- **C#:** `AnthropicNotFoundException`, `AnthropicRateLimitException`, `AnthropicApiException`
- **PHP:** `NotFoundException`, `RateLimitException`, `APIStatusException`

Go and Rust are the exceptions and do not use this chain shape. The Go SDK, for instance, returns a single `*anthropic.Error` for all non-2xx responses, which you unwrap with `errors.As` before branching on `StatusCode`.